Downloading a large batch of flagged messages on Claude Platform on AWS or Claude Models on Google Cloud (Anthropic managed) calls for pacing. The allowance is counted for the whole organization: 40 reads each minute, with a 429 error for those above it. Pacing won't rescue a request that carries the `anthropic-user-profile-id` header, which fails on these two platforms regardless. Both rules belong to message reads in Anthropic's beta Safety Cases API.